**Q: One private MCP server, two audiences: an agent my team is coding, and colleagues who chat in claude.ai. Does a single tunnel cover both?**

It doesn't. MCP tunnels, which give Claude a path to a private Model Context Protocol (MCP) server, are set up per product, and you choose the product by where the server will be used. Your coded agent, built with the Messages API or Managed Agents, falls under Claude Platform. Your colleagues in claude.ai fall under Claude Enterprise. Using the same server in both means getting access and setting up a tunnel for each.

The two access routes are separate. Request the research preview for Claude Platform, and ask your Anthropic account team for Claude Enterprise.